"The scan came back empty, so we're done," writes an engineer on a warehouse inventory agent. He ran `prefix_diff.py --scan` over the repository to look for edits that break preserved thinking, the Claude API check on models such as Claude Mythos 5.1 that requires everything before a replayed `thinking` block to match what produced it.

An empty result proves nothing about compliance. The scan matches regular expressions, and an application can always express an edit in words that the patterns do not know. The scan is optional, while reading the code by hand is mandatory: prompt assembly, tool declaration, history management, persistence and thinking handling all need review.

A scan with hits is only a reading list. Each lead is confirmed with the API's response or with the pair diff, which compares consecutive captured requests:

```text
python3 shared/preserved-thinking-migration/prefix_diff.py captures/conversation-0001.jsonl
```